**Finding deleted Salesforce records and diagnosing slow SOQL**

To diagnose a slow or selective SOQL query in Salesforce, it helps to see index usage, cost and cardinality. These make up the query plan, which the REST API returns when the statement is passed as `explain`:

```
GET /query?explain=<soql>
```

A separate need is to retrieve records that were archived or soft-deleted, the latter marked `IsDeleted=true`. The endpoint that includes them while otherwise working like `GET /query` is `GET /queryAll`. Both variants appear in the salesforce plugin's API reference in Anthropic's claude-tag-plugins repository.